Two things can keep the full Claude Code install script from reaching Bash when you run `curl -fsSL https://claude.ai/install.sh | bash`, a command that fetches the script and pipes it straight into the shell. The transfer can be cut off partway, which curl reports with exit code 56. Or curl can be unable to write what it fetched into the pipe, most often because Bash has already exited, which it reports with exit code 23. The messages read `curl: (56) Failure writing output to destination` and `curl: (23) Failure writing output to destination` respectively.